Work-splitting instructions tell a Claude Managed Agents (beta) agent how a workflow run, its background program of many agents, should divide and check a job. They are plain prompt text, for example:

```text
In a run, use one agent per contract. Then have a second agent review every contract, not only the ones where the first agent found something, and look for what the first agent missed. Anything that fails the review gets redone and reviewed again.
```

Workflow runs need the `multiagent_20261001` type, which Amazon Bedrock doesn't provide.